**The CrowdStrike Falcon Fusion Plugin: An Overview**

CrowdStrike Falcon Fusion is a plugin in the Claude marketplace, listed at claude.com/marketplace/plugins/crowdstrike-falcon-fusion. It supplies skills for authoring, deploying and executing Falcon Fusion workflows. Its feature set consists of live action discovery, YAML authoring with schema validation, workflow import and release, execution monitoring, and Falcon Next-Gen SIEM lookup files.

The starting point is a natural language prompt. According to the marketplace listing, the user describes what to automate, and Claude carries that description through to a running workflow. Claude discovers real action IDs from the live API, writes the workflow as YAML with correct schema and CEL expressions, and validates the result against the Charlotte JSON schema. It then imports the workflow to the user's CID, which is the destination for the import, releases the workflow, and triggers its execution.

Five specialized skills divide this work, and together they cover the full lifecycle of a workflow:

1. orchestration
2. authoring
3. deployment
4. execution
5. lookup file management

Selection among the skills is handled by a component called the skill router hook. The hook detects workflow intent in a request and loads the correct skill before Claude starts working.

Alongside the skills, the plugin ships with reference material. It includes 25 example workflows taken from CrowdStrike's Content Library, which serve as reference implementations. The listing characterizes these examples as production-grade.